A sales-forecasting agent on the Claude API works in a sandbox with the eval's input spreadsheets. For convenience, the developer left the expected totals in the same folder and added a line to the prompt: "Do not open the answers file."

That line is not a defence. Ground truth, the set of correct answers that the grader compares against, must be unreachable by the model under test, and the barrier has to be structural. Check each route by which an answer key can leak:

- a file in the sandbox
- a checked-out repo
- leftover commit history
- a grader prompt that the model can see
- the open web, if the model has search

Here the fix is to move the expected totals out of the sandbox altogether. If they were ever committed to a repo that the agent can read, the history has to be dealt with too.